`render_citation_page`, the CAIS tool used to show a page that CAISey cited, returns the cited pages as images. Its result is a `pages` list, and every entry in the list has two fields: `page_num`, and `image_base64`, which holds a JPEG. The results can be very large. Anthropic's Claude for Financial Advisors plugin reports that one page has run to about two million characters, which is more than a client may pass on whole.